On Amazon Bedrock (bedrock-runtime), Claude vision (image input) appears under a single API. The Messages API is available there for all Claude models, and Claude Managed Agents has no vision entry. Images sent this way follow three rules: they are base64 sources embedded in the request body, none exceeds 5 MB once base64-encoded, and together they fit within the platform's lower total request size. URL references and Files API `file_id` references are excluded.